Deliberate overlap is how a Claude Managed Agents client avoids gaps, given that the live event stream replays nothing. Open `client.beta.sessions.events.stream(session_id=...)` first in the Python SDK, then call `client.beta.sessions.events.list(session_id=...)`. Some events may now show up in both places, so pass history along before the stream and use `event.id` to drop repeats. Apply these steps to the initial connection as well as to each reconnect. The technique is known as the consolidation pattern.